**I can open the channel in Slack myself, so why does the Claude Tag API's Set Up Slack Channel request say 404?**

Your own view of the channel isn't what gets tested. In the Claude Tag API (beta, for Claude Enterprise organizations), a setup request confirms four things before anything else, so verify each in Slack:

1. The channel belongs to the workspace that you named.
2. It hasn't been archived.
3. Claude's Slack app can see it.
4. The app is installed in the workspace.

The fourth condition changes when your organization owns the workspace through a Slack Enterprise Grid: the installation must then be on the Grid. If all four hold, list your workspaces without a filter, using the same key and headers, to narrow down the cause.